Every check passes, yet the MCP tunnel client in your Claude Enterprise install still has no connection. Two causes fit that picture. One is that the tunnel is at capacity. The other shows up in the tunnel client's log as the message `exceeds limit 100`. You have to look for each yourself, since neither one makes the client's `doctor` command fail.